Claude 4-series models supported by the Claude Managed Agents session event stream (beta) number six. Four are Opus models: `claude-opus-4-8`, `claude-opus-4-7`, `claude-opus-4-6` and `claude-opus-4-5-20251101`. The other two are `claude-sonnet-4-6` and `claude-haiku-4-5-20251001`. With any of these, an application can send events to a session and stream the events that come back.